**Claude Tag API request headers for cURL**

`x-api-key`, `anthropic-version`, and `anthropic-beta` go on every cURL request to the Claude Tag API, which is in beta and open to Claude Enterprise organizations only. `x-api-key` holds the Enterprise Admin API key, and the other two have these values:

```
x-api-key: <your key>
anthropic-version: 2026-10-21
anthropic-beta: experimental-claude-tag-2026-10-21
```

A fourth header, `content-type`, is sent only when the request has a JSON body:

```
content-type: application/json
```